Guests at a boutique hotel text a Claude API concierge for breakfast hours or a taxi. A typical exchange involves one small tool call and ends two turns later. Hoping to cut costs, the developer has drafted a ticket to add history clearing, summarizing and helper loops.

Those ideas belong to agent-loop hygiene: context editing (clearing old tool uses or thinking), compaction (server-side summarize-and-continue), client-side pruning (collapsing bulky tool results to one-line extracts) and subagents (nested loops that return one line). Their purpose is to keep long loops from compounding in cost.

They are relevant only when the workload's cost profile shows deep loops with bulky results that accumulate. Short loops such as the concierge's never trigger them, so the added machinery is pure overhead. The ticket can be closed unless a profile later shows long, result-heavy sessions.